**Token arrives, but there's no `usage.fallback_credit`**

*Using `fallback-credit-2026-06-01` with the Claude API. Refusals carry the token. No outcome object on the retry. Bug?*

This is expected with that beta. Four betas make a Claude refusal return the token fields, `stop_details.fallback_credit_token` and `fallback_has_prefill_claim`: `fallback-credit-2026-07-01`, `fallback-credit-2026-06-01`, `server-side-fallback-2026-07-01` and `server-side-fallback-2026-06-01`. That is why your refusals have tokens.

The object form and the outcome are narrower. Only `fallback-credit-2026-07-01` enables them, and the outcome is the `usage.fallback_credit` object that reports how the redemption went. The June beta and both server-side betas leave it off, even the server-side one dated July. Switch to `fallback-credit-2026-07-01` to see it. The refused request and the retry don't need the same fallback beta, and the feature is still in beta.